Dmitri manages Claude Desktop for a furniture retailer and wants staff to confirm every change Claude makes in Microsoft 365, while file deletion stays blocked.

The local Microsoft 365 connector has 31 write tools that can run without a prompt, as in Auto mode. To keep the prompt, he sets each one to `"ask"` in the entry's `toolPolicy`:

```text
Mail (16): outlook_batch_delete_messages, outlook_batch_modify_labels,
outlook_create_draft, outlook_create_filter, outlook_create_label,
outlook_create_reply_all_draft, outlook_create_reply_draft,
outlook_delete_draft, outlook_delete_filter, outlook_delete_label,
outlook_modify_labels, outlook_modify_thread_labels, outlook_trash_thread,
outlook_untrash_thread, outlook_update_draft, outlook_update_label

Files and lists (11): sharepoint_copy_item, sharepoint_create_folder,
sharepoint_create_list_item, sharepoint_create_sharing_link,
sharepoint_delete_item, sharepoint_delete_list_item, sharepoint_move_item,
sharepoint_rename_item, sharepoint_update_file,
sharepoint_update_list_item, sharepoint_upload_file

OneNote and Teams (4): onenote_create_page, onenote_delete_page,
onenote_update_page, teams_create_chat
```

He leaves out every tool that he blocks, because `"ask"` under a tool's exact name overrides a `"blocked"` set for `"*"` or a wildcard. If a wildcard blocks `sharepoint_delete_item`, giving that name `"ask"` would lift the block. He makes the change before devices update.